**Recipe: one shared module that configures the Claude API client**

A Python project with several scripts can keep its Claude API settings in a single module. This recipe builds that module with the Anthropic Python SDK.

**Start minimal.** Run `pip install anthropic`. The smallest version of the module is `import anthropic` followed by `client = anthropic.Anthropic()`. No key appears in it, because the constructor resolves credentials from the environment. For local development that is preferred over a hardcoded key.

**Add the workspace if the key needs it.** An API key that is not scoped to one workspace is paired with an `anthropic-workspace-id` header, supplied through `default_headers`.

**Choose a timeout style.** A float means seconds, so `anthropic.Anthropic(timeout=20.0)` sets 20 seconds. Finer control comes from `anthropic.Timeout` and its `read`, `write` and `connect` keywords.

Combined, the module looks like this:

```python
import anthropic

client = anthropic.Anthropic(
    default_headers={"anthropic-workspace-id": "wrkspc_..."},
    timeout=anthropic.Timeout(60.0, read=5.0, write=10.0, connect=2.0),
)
```

**Let scripts deviate safely.** Both `timeout` and `max_retries` can be set in two places. Values given to the constructor belong to the client. A script that needs something different for one call uses `client.with_options()`, which applies the override to that call without mutating the shared client, so the other scripts keep the settings defined in the module.